**The safety margin inside `retry-after`**

The `retry-after` header on a 429 from the Claude Compliance API counts seconds to wait, and that count might include a small safety margin. It can therefore end slightly later than `anthropic-ratelimit-requests-reset`, the timestamp at which the rate-limit window resets. Follow `retry-after` when the two differ. The header can be absent, for example when an intermediary strips it. In that case use exponential backoff: begin with a 1-second delay and double it on each attempt, up to 60 seconds.